**Plan** is a permission mode of the Claude Code VS Code extension in which Claude describes what it intends to do and waits for your approval before making changes. **Accept edits** is another mode, in which Claude edits most files in your workspace without asking. A permission mode controls when Claude asks for approval, and you switch it by clicking the mode name at the bottom of the prompt box.